# Fewer dead stops in Claude Code 2.1.0

A coding agent is most useful when it can carry a task through without a person restarting it. Claude Code 2.1.0, released on January 7, 2026, included several improvements that reduced interruptions or made ongoing work easier to follow.

The first concerned long responses. When a response was cut off because it reached the output token limit, Claude Code had shown an error message. Version 2.1.0 changed this so that Claude continued automatically.

A second improvement applied to subagents, the agents that Claude Code ran through the Task tool. After this release, a subagent that was denied a permission kept working and could try an alternative approach.

Two further changes were about visibility. Skills began to show progress while executing, with each tool use displayed as it happened. In-place edits made with `sed` began to render as file edits with a diff preview, so that a change made through a shell command could be read like other file edits.

The same release touched how work gets started. Skill suggestions were reordered to put recently and frequently used skills first, and piped input became more reliable. The release notes gave this command as the example of piping:

```bash
cat refactor.md | claude
```

All of these changes arrived in 2.1.0. To find out whether an installation is at that version or later, run `claude --version`.